**Q: Got token totals from a Claude eval pass. We're on Vertex. Which rates turn that into dollars?**

Use the per-token prices of the provider that serves your requests, which in your case means looking up Vertex's prices. First-party Claude API prices describe first-party traffic, so an app on Vertex, Bedrock or another provider needs that provider's rates.

Keep cached reads separate when you multiply. A cached read costs less than a base input token, and the price differs by model, so look up the rate for the model you're testing instead of applying one fixed ratio. Multiplying the summed `usage` totals by these prices gives the cost of one pass over the eval set at one rep.